Most requests in an agent loop repeat everything the previous request sent and add a little more. On the Claude API, the repeated part can be read from the cache while just the new part gets written, provided each request ends with a cache breakpoint. The exceptions are the first request, which has no earlier prompt to read, and any request that begins over 5 minutes after the one before; both write their full prompt. This is prompt caching with the 5-minute lifetime, the billing Anthropic applied at Claude Opus 5.5 list prices (model tokens only, no tool charges) when costing its elapsed-time experiments.